**Spotify built background agents on the Claude Agent SDK, correct?**

Correct, as Boris Cherny, Creator of Claude Code at Anthropic, described it. While asking Spotify's Niklas Gustavsson about infrastructure in their Office Hours interview, Cherny noted that Spotify had built Honk. He traced a path "from the earliest days of experimenting with models, to building Honk, to building background agents on the Claude Agent SDK," told Gustavsson that "you see the future before other people do," and asked what about the culture or the people led to this. Gustavsson began his answer with the history of Spotify's effort to automate code maintenance.